**Timeline: the hooks of Cognee Memory across a Claude Code session**

Cognee Memory is a Claude marketplace plugin that supplies Claude Code with a Cognee knowledge graph memory, in local mode or with Cognee Cloud. According to its listing, it provides persistent learning across sessions, session-aware storage and auto-routing recall. The plugin uses eight hooks, each of which is tied to an event. Seven have a described trigger and can be laid along a session.

1. **The session opens.** SessionStart runs.
2. **A prompt is submitted.** UserPromptSubmit runs.
3. **A tool call is about to happen.** PreToolUse runs before it.
4. **The tool call is over.** PostToolUse runs after it.
5. **Claude finishes responding.** Stop runs.
6. **The conversation is about to be compacted.** PreCompact runs first.
7. **The session closes.** SessionEnd runs.

The remaining hook is named StopFailure.

Hooks account for the automatic side of the plugin's searching: on every prompt, session memory is searched through them without being asked. Other searches are explicit. The cognee-search skill is invoked for tasks such as searching the permanent knowledge graph or filtering a search by category.

After the work is done, the coding-agent sessions that Cognee recorded can become a report. The cognee-standup component builds a standup or status update for each project from the prompts, tool calls, edited files and whatever was left open. Its description limits its use to cases where the user explicitly asks for a standup.